Lena maintains a research assistant for a newsroom, built on the Claude Agent SDK, that relies on a remote search service. She expected every session to pause while that service connected, yet some sessions begin their first turn immediately, and she suspects the agent has no search tools in them.

The explanation is the cached tool list. The service is a Model Context Protocol (MCP) server, a component that supplies external tools to an agent. MCP servers start connecting when the session starts, and the first turn waits for some of them. It does not wait for an HTTP or SSE server that has a cached tool list. The first turn simply starts with the cached tools.

Without a cached list, the same server passed in `options.mcpServers` would hold the first turn until it connected or failed, with the connection timing out after `MCP_TIMEOUT`, 30 seconds by default.